**Cutover day is Friday. What string replaces `claude-fable-5-1`, and is there anything to check on capacity first?**

The new model name for Claude Fable 5.2 is `claude-fable-5-2`. In Python:

```python
model = "claude-fable-5-1"  # Before
model = "claude-fable-5-2"  # After
```

Amazon Bedrock is the exception. There you send an inference profile ID, such as `global.anthropic.claude-fable-5-2`, to the `bedrock-runtime` endpoint.

For capacity, look at your rate limits before any production traffic moves. Claude Fable 5.1 and Claude Fable 5 share one rate limit, while Claude Fable 5.2 has a separate limit of its own. The headroom you see today on Claude Fable 5.1 belongs to that shared limit, so check the Claude Fable 5.2 one directly.